When Claude writes an interactive page during a conversation or task and the Claude Desktop application shows it on the user's device, that page is called an artifact. On Claude for Government, a user can get one from either Chat (simple conversations) or Cowork (longer tasks with a local workspace folder). A security reviewer mapping where things run should place artifact display outside the sandbox virtual machine, on the device where Claude Desktop is running.